An application gets reliable prompt cache hits on quick Claude API exchanges, then loses them on jobs where Claude spends a long time thinking. One explanation is timing: work with long thinking can outlast the 5-minute cache. To keep hits across those jobs, the developer can switch to the longer option that prompt caching provides, the 1-hour cache duration.